Before AI-generated analysis is relied on for a legal decision, licensed attorneys should review it, and any conclusion should always be checked with qualified legal professionals. These warnings come from the disclaimer of a plugin that helps with legal workflows while stating plainly that it gives no legal advice. That plugin is Anthropic's Legal Productivity Plugin, published in anthropics/knowledge-work-plugins on GitHub.